The code execution tool in the Claude API has a Python environment that can process many kinds of files uploaded through the Files API. They include CSV, Excel (.xlsx and .xls), JSON, XML, images (JPEG, PNG, GIF, WebP), and text files (.txt, .md, .py, and others). The list names included types and isn't presented as exhaustive.